A transactional associate finishes marking up an agreement late in the day. She still owes an email to the client, a checklist for closing and slides for the board, and she dreads describing the same edits three more times.

According to Anthropic's article "Claude for the legal industry," Claude works directly inside Microsoft Word, Outlook, Excel and PowerPoint and carries context across all four apps. A redline, the marked-up version of a contract, finished in Word doesn't need to be re-explained when it becomes a cover note in Outlook, a closing checklist in Excel or a board summary in PowerPoint.

Her crowded inbox is covered as well. In Outlook, Claude triages incoming matter work by flagging contract requests, drafting responses and cover notes, and scheduling follow-ups so that nothing piles up.